A family office principal reads an earnings preview and asks what day the stated company values refer to, since the data may have been pulled before the report was dated. The `earnings-preview-single` skill in the S&P Global plugin (anthropics/financial-services) covers this with its Market Cap Date-Stamp rule. Market cap is reported using the `retrieval_date` stored in `peer-market-caps.csv`, which holds one row per ticker:

```
ticker,market_cap,retrieval_date,source
D,55900000000,2026-02-19,get_capitalization_from_identifiers(identifier='D',capitalization='market_cap')
```

In this sample row, the market cap of 55900000000 for ticker D is dated 2026-02-19. Claude is told to write each row immediately after the `market_cap` call returns. If the retrieval date differs from the report date, the skill requires the difference to be noted in the report's appendix.